Priya, a platform engineer, turned on Claude Code's restrictions for shell commands and assumed her cluster login was now out of reach. Then she watched a command print the contents of `~/.kube/config`.

This is the default behavior of Bash sandboxing in Claude Code, where the operating system limits shell commands' writes and network access. A sandboxed command can still read most files Priya herself can read on the computer running Claude Code, including credential files such as `~/.npmrc` and `~/.kube/config`. Only some common credential locations are hidden by default.

To hide this file from sandboxed commands, she adds a `deny` entry for its path to `sandbox.credentials.files` in `~/.claude/settings.json`. To limit reads in her home folder more broadly, she can set `permissions.blockReadsOutsideWorkingDirectories` to `true` in a settings file, which requires Claude Code v2.1.257 or later.